**I published my MCP server to the MCP Registry last week. Why can't anyone find it in Claude?**

Claude doesn't draw its connector listings from the MCP Registry. The Anthropic Directory, which holds the reviewed MCP servers that Claude users can browse and search as connectors, is independent of the open MCP Registry at registry.modelcontextprotocol.io. It's also independent of the `modelcontextprotocol/servers` GitHub repository. Publishing to either one doesn't surface your server in Claude, so your Registry entry has no effect on in-product discovery. Only an Anthropic Directory listing makes a connector discoverable inside Claude. Until you have one, people can still add your server as a custom connector by entering its URL, but Claude never suggests custom connectors in chat.